Months after her first setup interview, an assistant corporate secretary finds that her company has changed its position on a recurring point. She wonders whether she is stuck with her original answers.

She isn't. Anthropic's Corporate Counsel Plugin (corporate-legal, in claude-for-legal) keeps her configuration in a practice profile, the file that the setup interview writes:

```
~/.claude/plugins/config/claude-for-legal/corporate-legal/CLAUDE.md
```

The profile is not static, and it improves as she uses the plugin. Skills tell her when an output relied on a default that she should tune, which shows her what to adjust.

She has three ways to make a change. She can re-run setup, she can edit the file directly, or she can tell a skill to record a new position. Setup is this command:

```
/corporate-legal:cold-start-interview
```